**I retrieved an `include` telemetry destination from the Claude API and can't find the workspaces it includes. Where are they?**

They aren't in the destination object. In the beta Telemetry Destinations endpoints, the workspace list of an `include` or `exclude` destination is kept outside that object, so retrieving the destination with `GET /v1/organizations/telemetry_destinations/{destination_id}` won't show it. To read the list, list the destination's workspaces with a separate call:

```
GET /v1/organizations/telemetry_destinations/{destination_id}/workspaces
```

An `exclude` destination works the same way as an `include` one here: its workspace list is also read through that call rather than from the destination itself.